**Ready-made instructions for tasks such as "Plan a vacation"**

Tasks such as planning a vacation, summarizing meetings or drafting an email can be packaged as instructions written in advance. Such a template directs the model to particular tools, meaning functions an MCP server executes, and particular resources, meaning read-only context data. Control over it belongs to the user, not to the model or the application. In the Model Context Protocol (MCP), these user-controlled templates are named prompts.